**An honor system for the research group's budget**

"Please use only your own workspace," reads the wiki at a podcast advertising firm. The research group has a capped workspace in the same Google Cloud project as production, and the administrator wonders whether the cap enforces anything or merely relies on good manners.

On Claude Models on Google Cloud (Anthropic managed), that cap restricts the workspace and not the people. The group's access comes from IAM roles granted on the Google Cloud project, and those roles let its members use every workspace in the project, including ones without a limit.

To make the budget binding, the administrator gives the researchers their own Google Cloud project, then opens the Claude Console and sets a limit for that project's Anthropic organization at `platform.claude.com/spending/spend-limits`. Usage can take a few hours to count, so some billed overshoot remains possible.